An author who wants to list an MCP server in Anthropic's connector directory for Claude needs to try each of its tools before submitting. Anthropic's pre-submission checklist names two ways to do that, and both are expected. One is to connect the server to Claude as a custom connector and call each tool from there. The other is to run each tool through the MCP Inspector, which is described at https://modelcontextprotocol.io/docs/tools/inspector. Testing only some of the tools, or using only one of the two routes, does not cover what the checklist asks for.